**Out-of-seats errors after correcting OneLogin mappings for Claude**

The email mapping is fixed and the full sync is done, yet new logins to Claude fail with an out-of-seats error. In an Enterprise plan or Console organization that provisions with SCIM through OneLogin, one cause is that accounts created earlier under incorrect emails still take up every contracted seat. Clearing them means contacting Anthropic Support, and a fresh invitation or re-provisioning may be needed for affected people once they are gone. These unusable wrong-email seats are called ghost accounts.